When a dashboard page misbehaves on load, the browser console often holds the clue. Claude can open the page, read those console messages, and narrow them down to a particular error type or pattern. Name the pattern you care about, such as errors raised while the page loads, because asking for all console output pulls in logs that may be very long. This debugging workflow comes from Claude Code connected to the Claude in Chrome extension.